# Who does what when a customer applies to Anthropic for EFS

Three parties act when Anthropic has told a platform that its customers apply directly for Enterprise Frontier Safeguards (EFS). The usual first three onboarding steps (checking eligibility, creating and marking the user profile, and waiting for approval of the mark) are replaced by the work below.

**The platform, once.** It accepts the EFS terms while setting up its organization. Having accepted the zero data retention (ZDR) terms earlier doesn't remove this step.

**The platform, for each customer.**

1. It creates a user profile if the customer has none, setting `access_type` to `application`. Java and PHP call the field `accessType`, C# and Go call it `AccessType`, and the CLI uses `--access-type`. A customer who serves Claude to their own customers gets two user profiles.
2. It sends the application instructions.
3. It retrieves the user profile on a schedule and checks feature statuses.
4. It sets up the customer's bucket and key.
5. It adds the user profile ID to every request.

Until step 5, the platform serves this customer as a customer without EFS.

**Anthropic.** It approves or declines the customer.

**The customer.** They apply, and they accept the EFS terms in the Verification Portal.

The `storage`, `cmek` and `human_review_exemption` features depend on two of these parties. All three become `active` after Anthropic has approved the customer and the customer has accepted the terms, so an approval with no acceptance isn't enough. The platform can't rely on the user profile to reveal a decline, because the response might not show one. It learns where the application stands by asking the customer.